In the Compliance API Activity Feed, `anthropic_access` identifies a human view of customer data by an Anthropic employee. The activity comes from Access Transparency, a feature for eligible customers, and is written when that feature is enabled for the organization. One such activity is written for each human view of retained covered content, which is prompt and response content from the Claude Messages API or Claude Code sessions that falls within the feature's scope.